To show whether a fix kept Claude's earlier reasoning valid, a developer needs starting numbers: what share of conversations broke, at which turn the first break came (median and range), and how much of the test slice replayed thinking. A break means an edit to already-sent content invalidated later `thinking` blocks. These figures form the baseline of a preserved-thinking migration report, used for Claude API models such as Claude Fable 5.1. Placed ahead of the baseline are the stated assumptions about scope, traffic classes, platform and model, enforcement status, and the quality bar.